**Pointing Claude at one particular file**

Tomasz writes firmware tools, and every time he asks about his parser he copies the whole file from his editor and pastes it into the prompt box. It is slow, and sometimes he pastes a stale version.

Claude Code in the Code tab of the Claude desktop app has a shorter route: typing `@filename` in the prompt box pulls that specific file into the conversation. For a file named `parser.c`, he can write:

```
@parser.c explain why empty lines cause an error
```

The `@` mention replaces the copy and paste step and tells Claude exactly which file matters. It is worth doing whenever a request depends on particular code, because the more context Claude has, the better the results. Using the Code tab requires a Pro, Max, Ultra, Team, or Enterprise subscription.